An IT administrator, Rafael, is preparing a one-page briefing for the legal department before it starts uploading its playbook and fallback clauses to Claude. One lawyer has already emailed to ask whether those files end up teaching Anthropic's models, and Rafael has been answering "I'll find out."

The answer he can give depends on the plan. On Claude Team and Enterprise plans, Anthropic's commercial terms apply, and under them customer content is not used to train Anthropic's models by default.

When Rafael writes this up, he should keep both qualifiers in the sentence: the statement concerns Team and Enterprise plans, and it describes the default. These are also the plans on which the department can share a project, a place for reusable files and instructions, among its reviewers.